A solar installer's proposal drafter holds a private key whose public half is registered with Okta. What the developer lacks is the exact request that turns this key into a token for reaching Claude.

Workload Identity Federation (WIF) on the Claude API accepts a JSON Web Token (JWT) from Okta as the identity token. The workload gets it by sending a POST to the Okta issuer URL plus `/v1/token` with four form fields, shown here as Python data:

```python
data = {
    "grant_type": "client_credentials",
    "scope": "anthropic.access",
    "client_assertion_type": "urn:ietf:params:oauth:client-assertion-type:jwt-bearer",
    "client_assertion": build_signed_client_assertion(),
}
```

`anthropic.access` is an example name; the scope has to be one granted to the service app, since Okta rejects `client_credentials` requests without a granted scope. `build_signed_client_assertion()` stands for the developer's own code, which builds an RFC 7523 JWT signed with the Okta app's private key.